In the Promptfoo evaluation for the claude-cookbooks classification guide from Anthropic, calling the Claude API and storing the results is Promptfoo's job. The prompt functions only return the prompt text, whereas their counterparts in the notebook `guide.ipynb` call the Claude API themselves. Apart from that change the functions match the notebook's exactly. There are 3 such prompts, and Promptfoo loads them from the file `prompts.py`.